Scriptivox is a plugin listed in the Claude marketplace for transcribing recordings. It takes meetings, interviews, podcasts and videos and produces text with speaker labels, so each passage is attributed to the person who said it. The listing describes a second step after transcription: the text can be turned into minutes, show notes or subtitles.